The `openshell-policy` demo in anthropics/claude-quickstarts runs the Discover phase, the staging phase that finds what an agent needs, on one laptop. The `../openshell/` quickstart must be run first; it installs OpenShell 0.1.2 and checks Docker, `jq` and the `ant` CLI. Python 3.11 or later is needed too. The gateway may be the one `../openshell` installs, or it may run in Docker for machines where OpenShell's binaries cannot run. The README notes that the whole demo has run end to end only the Docker way.